Developers can widen the Claude Code sandbox's network access on their own, since `sandbox.network.allowedDomains` may be set at any settings level. An administrator who wants only organization-deployed allow entries to count, including managed `allowedDomains` values and managed `WebFetch(domain:...)` allow rules, needs a lock that also blocks every other domain automatically for sandboxed commands. That lock is `sandbox.network.allowManagedDomainsOnly`, one of the keys Claude Code reads solely from managed settings.